**Gaps to fill after copying the refresh sample**

Copying Anthropic's full Linked billing refresh sample (Claude Platform OAuth, beta) doesn't finish the work. A `429` or a `503` refusal surfaces as an error, so the wait and resend are up to you. After a lost refresh, your code must pause other customers' refreshes across every replica. The sample's own lock, shown here in Python, can't coordinate replicas and needs a shared counterpart:

```python
connection_locks: defaultdict[str, threading.Lock] = defaultdict(threading.Lock)
```

Reading and writing tokens in your secret store is also yours to implement, in `load_tokens()` and `save_tokens()`.